Elena builds a two-stage data pipeline: one machine has an agent analyze a repository, and another applies the changes. Her code for shuttling conversation files between the machines keeps growing and feels fragile.

A Claude Agent SDK app does not have to resume a session across hosts at all. Session files stay local to the machine that made them, but often only the outcome matters. Elena can capture the results she needs, such as analysis output, decisions and file diffs, and keep them as ordinary application state. The second stage then starts a fresh session and includes those results in its prompt.

This approach is often more robust than shipping transcript files around. If she does need the full conversation on the other host, the SDK's alternatives are a session store adapter or moving the session file.